**I've written plenty of middleware before. When my Claude Code mod calls `next(e)`, what is on the other end, and do I get anything back?**

The pattern will be familiar, because the handlers for one event form a middleware chain. A hook (a mod's event handler) receives the event as `e` and the next handler as `next`. Calling `next(e)` runs whatever comes after you: another mod's hook, or, when you're at the end of the chain, Claude Code's own behavior for that event.

You do get something back. `next(e)` resolves to the result, which you can await, hold, and return:

```javascript
on('tool.call', async ($, e, next) => {
  const result = await next(e)
  return result
})
```

If a hook returns without calling `next`, the rest of the chain doesn't run.